A developer who has installed the tool but doesn't know what to ask can begin with whatever has been a nuisance all week. Before a push, "look at my working diff and tell me what looks risky" gets a sanity check. For unfamiliar code, "walk me through how [module] works" gives orientation. For an unreliable test, "the test in [file] is flaky — figure out why" starts the fix. These are the three suggested no-setup first tasks in Claude Code.